A low-code chatbot builder needs a settings form where customers configure page retrieval, and its developer has to know which fields to offer. The form maps onto the definition of Claude's web fetch tool in the Messages API.

Every definition has a `type`, which is the version, and `"name": "web_fetch"`. The optional parameters are `max_uses`, `allowed_domains`, `blocked_domains`, `url_sources`, `citations` and `max_content_tokens`. The form should not allow both domain lists at once, because `blocked_domains` cannot be combined with `allowed_domains`.

```json
{
  "type": "web_fetch_20250910",
  "name": "web_fetch",
  "max_uses": 10,
  "allowed_domains": ["example.com", "docs.example.com"],
  "citations": { "enabled": true },
  "max_content_tokens": 100000
}
```

Two more fields depend on the chosen version. `use_cache` requires `web_fetch_20260309` or later, and `response_inclusion` requires `web_fetch_20260318` or later, so the form should hide them when an older version is selected.